A factory-monitoring team runs Claude Managed Agents with a `self_hosted` environment, where its own worker supplies and runs the file and bash tools. The agent must query a maintenance service that takes an API key. The developer plans to store the key in a vault, Anthropic's credential store, and have it filled in for the agent's shell requests.

The credential type for that pattern is `environment_variable`, which shows the sandbox a placeholder and substitutes the real secret as requests leave. It is not yet supported in self-hosted sandboxes.

A custom tool is the alternative: a tool whose calls your application executes. The developer registers one for the maintenance lookup. The agent emits `agent.custom_tool_use`. The orchestrator, meaning the team's application driving the session, checks `evaluated_permission`, makes the call with the key it already holds if allowed, and returns `user.custom_tool_result`. The sandbox never sees the key.